# Questions and Answers: Risk Calibration in the litigation-legal Plugin's Interview

*These answers concern Pillar 1 (Risk calibration) of `/cold-start-interview`, the setup skill for the litigation-legal plugin in the GitHub repository anthropics/claude-for-legal.*

**Who goes through this pillar?**
It is part of the In-house path, which runs for the role `in-house` and is skipped for `firm-associate` and `solo`. The path exists to record once the frame that matters are triaged against (risk calibration, dispute landscape and how the counsel writes) so that every matter intake reads from it.

**What does the risk appetite answer change?**
The counsel describes in a sentence how the company approaches litigation. `/matter-briefing` and `/portfolio-status` are fed by that sentence, which sets how conservative or aggressive a matter briefing is in calling a matter's risk tier.

**What if the company has never articulated severity and likelihood bands?**
The skill has Claude offer a default 3×3 of severity × likelihood. Severity bands carry both dollar and non-dollar triggers, and likelihood has its own bands. The scripted response is: "Fair. A lot of counsel don't. Want to sketch now, or leave the default?"

**Which triggers count as materiality thresholds?**
Four are named: the reserve trigger, the disclosure trigger, the board/audit committee and GC-only escalation, where GC means general counsel. A reserve memo template or a disclosure checklist is the suggested seed document, an example of the team's own material.

**Is settlement authority purely a matter of dollars?**
No. Besides the dollar ladder it captures special carve-outs, such as structural relief needing the board whatever the amount.

**How is escalation asked?**
It is asked directly and in plain English: who receives a matter that needs something above the counsel's authority, whether a settlement offer above their band, a demand they can't answer alone or a hold decision that needs the GC? The reply may be a name, a role or "I decide myself."